**I've heard Honeybadger's MCP server only lets Claude look up error messages. Is that all it can do?**

No, Honeybadger's official MCP server, listed as a plugin in the Claude marketplace, covers more than error lookup. Per the listing, an AI assistant connected to it can search errors, inspect their stack traces, and identify which users were affected. It can also query logs and events with BadgerQL, which is what the listing names for log and event queries. Beyond investigation, the server lets the assistant manage dashboards, alarms, and check-ins in Honeybadger. Searching errors is the first capability the listing mentions, and the others extend from there into logs, events and monitoring setup.